**Q: How do I confirm a webhook really came from Zoom? Does the Zoom plugin for Claude show this?**

It does, in the `verifyWebhook` example of the partner-built Zoom plugin's distributed meeting reference (anthropics/knowledge-work-plugins). The timestamp comes from the `x-zm-request-timestamp` header, and any request more than 300 seconds from the current time is rejected to reduce replay risk. The function then computes an HMAC-SHA256, a keyed hash, with the secret over `v0:${ts}:${rawBody}`, prefixes the hex digest with `v0=`, and compares the result to the `x-zm-signature` header.

```ts
import crypto from 'crypto';

export function verifyWebhook(rawBody: string, ts: string, sig: string, secret: string): boolean {
  // reject stale requests to reduce replay risk
  const nowSec = Math.floor(Date.now() / 1000);
  const tsSec = Number(ts || 0);
  if (!Number.isFinite(tsSec) || Math.abs(nowSec - tsSec) > 300) return false;

  const msg = `v0:${ts}:${rawBody}`;
  const expected = `v0=${crypto.createHmac('sha256', secret).update(msg).digest('hex')}`;
  return sig === expected;
}
```